`enable_auto_chunking` set to `true` unlocks the 120,000-token limit for `voyage-context-4` and `voyage-context-3`, the contextualized chunk embedding models from Voyage AI by MongoDB that are called with `contextualized_embed()`. Without that setting, the total number of tokens across all inputs can't exceed 32,000. The lower cap is a sum over every input together, not an allowance per input. These are third-party models that Claude developers can use, since Anthropic offers no embedding model.